When an application tries to put a very lengthy document, such as a huge financial report, into one prompt to Claude, the text may be too big to go in at all. The cause is the hard token limit on prompts, which rules out very long documents as a single block. That size barrier is one of the serious limitations of the include-everything method and one reason developers turn to Retrieval Augmented Generation (RAG), which sends only relevant portions.